An application that needs state can still run on a stateless Model Context Protocol (MCP), just as most of the web runs on stateless HTTP. The request should specify the state, and where it cannot, it should carry a reference to state tracked by the server or the client. The one place the state cannot live is inside the protocol. This is how SEP-2575, "Make MCP Stateless" (created 2025-06-18, status Final), explains the limits of protocol-level statelessness.